# Worked example: a backend job on your own Zoom account

Suppose a developer is writing a server-side job that calls Zoom APIs for the company's own account, with no user interaction. The `zoom-oauth` skill of the Zoom plugin, found in anthropics/knowledge-work-plugins, leads to a flow in a few moves.

**Choosing the branch.** The skill's decision tree opens by asking what is being built. A chatbot only would go to the Client flow. An app for other users or accounts would face a further question about whether the device has a browser, ending in the Device Flow without one or the authorization code flow with one. This job is backend automation on the developer's own account, so the tree ends at Server-to-Server (S2S) OAuth.

**Naming the flow.** S2S OAuth is Account Authorization: a Server-to-Server app with the grant type `account_credentials`. Its industry names are Client Credentials Grant, M2M and two-legged OAuth. By the skill's definitions, M2M means Machine-to-Machine, for backend services, and two-legged OAuth runs between client and server with no user involved. Three-legged OAuth, which adds a user, is not what this job uses.

**Gathering prerequisites.** The developer creates a Zoom app in the Marketplace at marketplace.zoom.us and notes its Client ID and Client Secret. Because the flow is S2S, the Account ID is required too.

**Requesting a token.** All three values appear in the request:

```bash
POST https://zoom.us/oauth/token?grant_type=account_credentials&account_id={ACCOUNT_ID}

Headers:
Authorization: Basic {Base64(ClientID:ClientSecret)}
```

The Account ID fills the `account_id` parameter, while the Client ID and Client Secret are Base64-encoded together in the `Authorization` header.